A Claude Code plugin is the right tool when you want several skills, subagents, hooks, or MCP servers packaged as one unit, since each of those also works standalone. Installing a plugin gets you a setup someone else built, with one command and with updates from its marketplace, the catalog that lists it. Making a plugin lets you share your own setup, install it in many projects, or publish versioned releases.